A company's conspicuous absence from a conference is worth noticing, as is the roster of companies that are presenting, and this is why attendance lists are treated as valuable. Events that repeat, such as monthly industry data, call for a different habit: build a template and have it auto-populated. Both pieces of guidance come from the notes of the `catalyst-calendar` skill, which is part of Anthropic's anthropics/financial-services repository on GitHub.